**I've got one sprint to prepare our prompts and harness for Claude Fable 5.2. What goes on the audit list?**

Seven items carried over from earlier models:

- Standing instructions to delegate
- A token budget shown to the model in the prompt
- Harness code that edits earlier turns
- The "treat that answer as done" lines from Claude Opus 5.5 chat prompts
- Instructions to think less
- Style rules for writing
- Rules, notes, and memories that have built up

The review covers both prompt text and harness code. In Anthropic's testing of Claude Fable 5.2, some instructions and interventions designed for earlier models raised cost, some caused side effects, and some no longer had any effect.